Helping K-12 students learn more effectively while letting teachers and parents see all of a child's interactions with AI is the job of RileyBot, a learning assistant powered by Claude. Anthropic profiles it as a Claude Platform customer: a small company in the education industry, based in Europe. The two aims, better learning for students and complete transparency for the adults responsible for them, are how Anthropic's case study sums up the product.